**`browser_toolset_20260801` appears once per request**

`browser_toolset_20260801` declares the browser use tool in a Claude Messages API request, and the `tools` array may hold just one browser toolset entry. The entry carries no `name` field, yet the name `browser` is off limits to every other entry in that request. Member names are treated differently: a custom tool may be called `screenshot`, since `toolset_name` distinguishes the calls. The minimal entry is:

```json
{ "type": "browser_toolset_20260801" }
```